**What scope does a Zoom playlist operation use?**

Making a new playlist in Zoom Video Management is tied to the granular OAuth scope `video_mgmt:write:playlist`. Editing an existing one uses `video_mgmt:update:playlist`, and deleting one uses `video_mgmt:delete:playlist`. Listing playlists takes the plural read scope `video_mgmt:read:list_playlists`. Each of these is paired with a version ending in `:admin`. The endpoints concerned are Create a playlist, Update playlist, Delete playlist and List playlists, found in the Playlists table of the Zoom plugin's granular scopes reference (oauth skill, anthropics/knowledge-work-plugins).